**Automating offboarding: how does a server unlink a customer?**

*When an account closes on our side, a job should end its Claude Platform OAuth link. What are my options, and what does each need?*

Linked billing (beta) gives your back end two routes, and each takes a different credential:

1. **The unlink endpoint.** Authenticate as your app's operator service account, with an access token from Workload Identity Federation. The federation rule must have the `workspace:developer` scope, which is the default.
2. **`auth.claude.com`.** Present your app's client authentication, such as a client assertion JWT for your app's **Expected audience**.

Give the job the credential that matches the route you choose. Be aware that unlinking stops new requests that bill the customer until you exchange the code of a new approval.